**`Image was too large` and related Claude Code errors**

`Image was too large` is one of the request errors Claude Code uses for image problems. Another is `API Error: an image in the conversation could not be processed and was removed`, which says that an image failed processing and was taken out of the conversation. These messages are the same across the CLI, the Desktop app and cloud sessions.